# Architecture notes: the systems around a self-hosted Claude Managed Agents server

Running Claude Managed Agents on your own server changes how an application reaches neighboring systems. These notes cover four connections.

**Direct model calls.** The server implements Managed Agents only. A request for the Messages API, or for any other API outside Managed Agents, gets a `404` error. Plan for two SDK clients: one addressed to the self-hosted server for agents and sessions, and another addressed to the Claude API or to your inference provider for everything else.

**Agent identity.** The hosted service offers workload authorization grants that Anthropic signs. A self-hosted server takes over the issuer role, so the design replaces those grants with a token that the server signs for each agent.

**Gateway tokens.** A server can forward session metadata keys to obtain short-lived gateway tokens. If yours does, the values must be known when the session is created. Suppose the forwarded key identifies a team: a service that creates the session first and attaches the team afterward receives a `400` error, and so does one that later edits or removes the key. Resolve the values before the create call.

**External tools, code, and secrets.** Three connections are blocked until the matching server setting is in place:

- An agent that names an MCP server can't be saved until MCP servers are set up.
- A session can't be created with a `github_repository` resource until Git repositories are set up.
- A credential of type `environment_variable` can't be created until environment variable credentials are set up.